"AI Fluency: Framework and foundations" is a free course at Claude Academy, the learning site from Anthropic's education team. It teaches how to collaborate with AI in four ways at once: effectively, efficiently, ethically, and safely. The course does this with the 4D framework, whose parts are Delegation, Description, Discernment, and Diligence.